**How long a timeout should I put on waiting for the idle event?**

*My Claude Managed Agents session uses async tools. One call needs approval, and my worker blocks until `session.status_idle` arrives. Sometimes it hangs forever.*

A timeout won't fix this, because the event you are waiting for might never be sent. With async tools, the agent can continue its other work while one call waits for your confirmation, so the session may not go idle at all.

Trigger on the tool-use event instead. When an `agent.tool_use`, `agent.mcp_tool_use` or `agent.custom_tool_use` event arrives with `evaluated_permission` set to `"ask"`, send a `user.tool_confirmation` event that passes that event's ID as `tool_use_id` and sets `result` to `"allow"` or `"deny"`. Managed Agents permission policies are in beta.